A team with three Standard seats and two Premium seats receives $260 a month in Claude Platform credit: three times $20 plus two times $100. That sum is the pooled monthly API credit of a Claude Team plan, and the same rates hold for discounted Team plans (Nonprofit, Scientists). The seats counted are those on the plan at the moment of the grant. However many seats there are, the single shared balance cannot exceed $500 a month.